**Q: Limits on Claude artifact email invites? How many people, and do they expire?**

Each artifact can have up to 50 invited people from outside your organization. That count includes both pending and accepted invitations, so an invitation nobody has opened yet still takes a slot. Pending invitations expire after 30 days. Once a person accepts, the invitation doesn't expire. Invitation emails are in English. These rules apply to inviting people by email, which is in beta on Pro, Max, Ultra, Team, and Enterprise plans. To see when a specific pending invitation expires, point at it under Pending invites in the artifact's Share menu.